A deploy script that needs an authentication health check should not take it from the exit code of the Anthropic CLI's status command, which only reports status. What the command does offer is a diagnosis a person can read. It names the credential source that `ant` chose for Claude API calls and the profile that won. That command is:

```sh
ant auth status
```